# Evolving MCP transport bindings

Work on transport bindings in the Model Context Protocol (MCP), along with the protocol architecture adjacent to transports, is the focus of one active working group. A contributor interested in how these evolve can find the group on Discord at `#transports-wg`. Led by Kurtis Van Gent and Shaun Smith, it is named Transports.